A beekeeping logbook turns dictated hive inspections into tidy notes with Claude. Its startup code builds one HTTP client and hands it to the Claude client. Since moving to the `anthropic` Python SDK 1.x, the app dies while starting, before any note is sent.

The cause is the origin of that HTTP client. Version 1.x runs on `httpx2`, the API-compatible fork of `httpx`, and an old `httpx.Client` or `httpx.AsyncClient` passed as `http_client=` raises `TypeError` when the SDK client is constructed. Building it from `httpx2` fixes the crash:

```python
# Raises TypeError on 1.x
import httpx
from anthropic import Anthropic

client = Anthropic(http_client=httpx.Client())
```

```python
# Works on 1.x
import httpx2
from anthropic import Anthropic

client = Anthropic(http_client=httpx2.Client())
```

The SDK's own `anthropic.DefaultHttpxClient` is another option, since it is already based on `httpx2`.